`client.beta().organization().apps().projects().tags()` reads and changes the tags of a project in the Anthropic Rust SDK. It is a beta resource with two methods that share the path `/v1/organizations/apps/projects/{claude_project_id}/tags`. `retrieve(TagRetrieveParams)` sends `GET` to read the tags, and `update(TagUpdateParams)` sends `POST` to change them. Awaiting either call returns `BetaProjectTags`.

```rust
// params: TagRetrieveParams
client.beta().organization().apps().projects().tags().retrieve(params).await
// returns BetaProjectTags
```